A freelancer has just approved a build plan for her own app and asks whether she can reuse the container image she pushed yesterday for the sample app. According to the CLAUDE.md in Anthropic's archived riv2025-long-horizon-coding-agent-demo repository, she has to rebuild the Docker image, because the prompts are baked into it and her new plan lives under `prompts/{name}/`.

Otherwise, launching a new project follows the same steps as deploying the Canopy demo app, with the project's name passed as `PROJECT_NAME={name}`. After the Docker rebuild she runs:

```bash
make update-runtime-env PROJECT_NAME={name}
make reset
```

She then creates a GitHub issue that references her project and triggers the agent workflow. Claude Code, guiding her through the launch, is told to finish by showing the monitoring commands.